**What does the Claude Tag budget warning in Slack look like? I want to tell my team how to recognize it.**

The message begins with this text:

```
:warning: Heads up
```

It then names the share of the limit that has been used and says that an Owner of your Claude organization can raise the limit. Claude posts it when usage passes 75% and again at 90% of the monthly spend limit, which is the cap on how much of the organization's usage balance Claude Tag can use. A channel with its own per-channel limit gets the same two heads-ups for that limit.